**I'm about to paste `ant --debug` output into a public issue. The CLI scrubs secrets from it, doesn't it?**

Only some of them, so read the output first. In the Anthropic CLI (`ant`), `--debug` prints HTTP requests and responses to stderr, and it redacts just a fixed list of request headers: `Authorization`, `X-Api-Key`, `Cookie` and a few others.

These print in full:

- request and response bodies, including prompts, uploaded files and vault secrets
- response headers
- request headers outside the fixed list, such as a token set in `ANTHROPIC_CUSTOM_HEADERS`

Since the trace goes to stderr, you can save it to a file, inspect it, and remove anything sensitive before posting:

```sh
ant models list --format json --debug 2> debug.log
```